**Q: We'd rather not keep files on the collector host. Can the Claude Desktop on 3P logs go to S3, and what does the YAML look like?**

They can. The S3 exporter in the OpenTelemetry Collector's contrib distribution writes logs from Claude Desktop on third-party (3P) to a bucket:

```yaml
exporters:
  awss3/claude:
    s3uploader:
      region: <region>
      s3_bucket: <bucket-name>
      s3_prefix: desktop
      unique_key_func_name: uuidv7  # no two files get the same name
    marshaler: otlp_json
service:
  pipelines:
    logs:
      receivers: [otlp]
      exporters: [awss3/claude]  # plus your existing exporters
```

Fill in your region and bucket name, give the collector credentials that can write to the bucket, and restart it. Let only the people who analyze the files read the bucket, because the records identify users and can hold captured content.